A Privacy Impact Assessment drafted with Anthropic's claude-for-legal privacy-legal plugin may not hold as written when the controller, the processing activity or the affected data subjects come under a jurisdiction other than the one configured. The stated reason is that lawful bases, assessment triggers and privacy rules differ materially between GDPR, state consumer privacy laws and sectoral regimes. This jurisdiction assumption is spelled out in the `pia-generation` skill, which relies on the scope set in the user's configuration.